Priya maintains an open-source MCP server and finds a design document describing long-running tool calls in great detail. She wants to build directly from it but wonders whether it describes the protocol as it stands today.

The document is SEP-2663, the Tasks Extension, a Model Context Protocol proposal on the Extensions Track. It was created on 2026-04-27 by Luca Chang and Caitie McCaffrey on behalf of the Agents Working Group, and it has reached Final status. A Final SEP is kept as a historical record of the design as accepted, so protocol changes made after finalization do not appear in it. Priya can read SEP-2663 to understand why tasks were designed the way they were. For the requirements her server must meet, she should follow the current MCP specification and its changelog, which are authoritative.